**The `binder-design` Role**

`binder-design` is the example Kubernetes Role in Binder Gauntlet's cluster README (anthropics/life-sciences), written for Route B, which runs GPU steps as batch jobs. Bound to a user or service account, it confines the identity to one namespace, with nothing cluster-wide and no node access.

```yaml
kind: Role
apiVersion: rbac.authorization.k8s.io/v1
metadata: {name: binder-design, namespace: <your-namespace>}
rules:
  - {apiGroups: ["batch"], resources: ["jobs"], verbs: ["create", "get", "list", "watch", "patch", "delete"]}
  - {apiGroups: [""], resources: ["pods", "persistentvolumeclaims"], verbs: ["create", "get", "list", "watch", "patch", "delete"]}
  - {apiGroups: [""], resources: ["pods/log"], verbs: ["get"]}
  - {apiGroups: [""], resources: ["pods/exec"], verbs: ["create", "get"]}
```

The README calls roughly this shape enough on a default cluster. It should be checked against admission policies, because some sites also require quotas, priority classes or pod-security labels on the namespace.